SharedArrayBuffer, the web API for shared memory in JavaScript, is required by six features of the Zoom Meeting SDK for Web. The partner-built Zoom plugin in Anthropic's knowledge-work-plugins repository lists them as 720p (HD) video sending, 1080p video for webinar attendees, gallery view of up to 25 videos, virtual backgrounds, background noise suppression, and sharing tab audio, the last of these on Chrome and Edge.